# Practice problem: counting the 14 days

**Setup.** A language-learning site has a live OAuth app for Sign in with Claude, a beta service managed in the Claude Console. The app follows the standard publishing flow. It has no Linked billing, isn't organization-only, isn't under invoiced billing, and has no EU default workspace, which are the four cases that work differently.

- Day 0: the team uploads a new logo.
- Day 9: with no decision yet, the team renames the app.
- Day 11: someone proposes moving the homepage from `example.com` to `learn.example.com`.

**Question 1. What do users experience after day 0?** The logo saves immediately and the app returns to review. Sign-in usually continues, but people see the homepage's hostname in place of the name and logo.

**Question 2. Does the rename buy more time?** No. A further change doesn't restart the 14 days. If Anthropic hasn't approved after 14 days counted from the logo change, or declines it, only test users can sign in.

**Question 3. What would the day 11 move do?** It changes the homepage's hostname, and a subdomain counts, as does `www.`. Sign-in would be limited to test users until Anthropic approves the new hostname. Adding or removing a hostname is treated the same way.

**Question 4. Could the team undo that by switching back?** No. Reverting leaves the limit in place.

**Question 5. Would `claude-lessons.example.com` be a safer choice?** No. A homepage hostname that contains or imitates `claude` or `anthropic` restricts sign-in to test users.